# Access ticket: a triage engineer becomes a Safety Case reviewer

**Request.** "I've been triaging Enterprise Frontier Safeguards alerts and I start reviewing next week. What changes on our Amazon S3 Case bucket?"

**Background.** In this beta feature, Anthropic writes a Safety Case (a JSON file asking your team to investigate messages) to the Case bucket, along with a Transcript for each message that it has a copy of. The team investigates, puts a response file in the same bucket, and Anthropic closes the case. Anthropic may also write Safety Notices about the cases.

**Reply.** Anthropic recommends dividing access by prefix so that triage staff don't see prompts and responses. The role change adds two prefixes:

| Prefix | Contents | As triage | As reviewer |
| --- | --- | --- | --- |
| `review-cases/` | One file per Safety Case | Read | Read |
| `review-notices/` | Safety Notices written as files | Read | Read |
| `transcripts/flagged/` | A Transcript of each message in a case | None | Read |
| `review-responses/` | The team's response file per case | None | Write |

Reading a prefix takes three permissions: `s3:GetObject` on that prefix, `s3:ListBucket` on the bucket, and `kms:Decrypt` on the bucket's key. We will extend your `s3:GetObject` grant to `transcripts/flagged/` and add the same path to the `s3:prefix` condition that limits your `s3:ListBucket` permission. We won't open all of `transcripts/`, since the remainder can hold requests that never lead to a Safety Case.

Writing takes two more permissions on top of those: `s3:PutObject` on `review-responses/*`, and `kms:GenerateDataKey` on the key. Both are required, so the ticket includes a change to the key permissions as well as the bucket permissions.